**How to get started with Claude in Microsoft 365**

Claude for Microsoft 365 runs as an add-in inside Word, Excel, PowerPoint and Outlook, where it acts on the files and spaces you have open. These steps take you from installation to a first useful result.

1. **Find out who controls add-ins.** If your IT team manages add-ins, check with them.
2. **Install the Claude add-in for the app you use most.** Excel, PowerPoint and Word share one set of setup instructions, which also covers plan availability. Claude for Outlook has its own listing and its own setup.
3. **Open a real document** that you are working on this week.
4. **Try one move with Claude inside the app.**

If you start in Excel, choose from what Claude does there. It analyzes data, writes formulas, and debugs `#REF!` errors and circular references. It can run scenario tests without breaking the model, build a sheet from a template, and cite back to specific cells. Debugging one formula makes a good first task.

If you start in PowerPoint, select a slide, because Claude operates on whichever slide you have selected. It reads your slide master, fonts and color scheme, then builds slides that match them. When a slide needs a chart, Claude generates a native, editable one instead of a pasted image.

Other small first tasks include refining a paragraph in Word or building a slide from a passage in a Word document.